**Q: My local stdio MCP server crashed mid-session. Tool search is off. Did Claude Code just lose the prompt cache?**

No, the cache survives. Without tool search, MCP tool definitions are loaded upfront in the system prompt layer, so what matters is whether that set of definitions changes between requests. When a server drops out with no action on your part, and a stdio server's process exiting is one such case, Claude Code leaves the server's definitions unchanged in the next request. The prefix still matches and the cache is kept.

Removing tools intentionally has the opposite result. Disabling the server in `/mcp` or removing a tool with a deny rule takes the definition out of the request and invalidates the cache.